After each clinical team meeting, Aisha does the same short chain of work with a set of notes. She wonders whether she has to write separate instructions for Claude for every step, or whether one set can handle the whole chain.

A Claude skill, which is a set of written instructions Claude opens when a job matches it, can be as small as one step or can span several steps that belong together. Aisha can write one skill for steps that naturally go together, or a single-step skill when only one piece needs handing off.

To decide what to turn into a skill first, Claude Academy's AI Fluency for Scientists (beta) course suggests looking at the jobs you repeat most often. Those recurring jobs are the strongest candidates, since a well-scoped skill does something you need frequently.